**Decision Guide: May This Cell Be Marked `answered`?**

Sub-agents running the tabular-review skill, from the corporate-legal plugin in Anthropic's claude-for-legal repository, fill one table row per document. Each cell needs a `state`. A blank is never allowed, because it hides information; when no positive answer is possible, the cell takes `not_present`, `unclear` or `needs_review`. The questions below show when a cell qualifies as `answered` and when it goes to `needs_review`.

**Can the exact supporting text be located and copied?** If it cannot, the state is `needs_review`, the `value` is null, and `notes` must contain:

```
quote_unavailable: <reason>
```

The skill lists the situations that trigger this: the source is truncated, the OCR is garbage, the provision is implied but not written, or the heading is visible but the body was not loaded.

**Is the quote a true copy?** To support `state: answered`, the `quote` must be contiguous source text, copied character for character and retrievable at the `location` that the cell cites. A quote fails if it was built from a heading plus expected boilerplate, paraphrased, reconstructed from memory of how such clauses usually read, or stitched with ellipses across non-contiguous text. The skill says that setting `state: answered` with a composed or reconstructed quote is never acceptable.

**Does the answer need a person's judgment?** Even with the text in hand, some cells belong in `needs_review`, which means something was found but a human must make the call. Use it for an edge case, for unusual drafting, or where the answer depends on a judgment that the schema of columns doesn't capture.